**We added one server tool last month to an app that otherwise uses client tools. Does that change our Claude Opus 5.6 migration?**

Yes, it adds a step. Using server tools and client tools together is the condition that triggers a check of your tool loop, the code that handles tool calls and keeps the conversation going. A single server tool alongside your client tools is enough to meet it. The Claude Opus 5.6 migration checklist applies this item to every starting model, so it holds for Claude Opus 5.5, the older Opus models and the Sonnet models alike. Run the mixed-tool flow on Claude Opus 5.6 in a development environment before production traffic goes there.